**`Origin` header validation on `/mcp`**

The `Origin` header has to be validated on the `/mcp` endpoint of a remote streamable-HTTP MCP server. The deployment checklist in the `build-mcp-server` skill, part of Anthropic's `mcp-server-dev` plugin, marks this item "spec MUST", meaning that the MCP specification requires it. The checklist also gives the purpose of the check, which is the prevention of DNS rebinding.